**SEP-2243: server handling of missing headers**

SEP-2243, the Model Context Protocol (MCP) proposal created 2026-02-04 for the Streamable HTTP transport, sets two backward-compatibility rules for servers. A server implementing the new protocol version MUST reject requests that lack the required standard headers, which are `Mcp-Method` and, where it applies, `Mcp-Name`. The same server MAY support older clients by accepting requests without these headers when an older protocol version is negotiated. The second rule is a permission and not an obligation. The SEP is Final and kept as a historical record, so the current specification governs.